`archive` is the cleanup method for Claude Managed Agents resources in the Anthropic Python SDK's beta surface. Sessions, environments and agents each have one, and each takes the resource's ID. The MongoDB Atlas cookbook first waits for the session to reach idle status with its own helper, `wait_for_idle_status`, and then archives the session, the environment and the agent.

```python
from utilities import wait_for_idle_status  # cookbook helper

wait_for_idle_status(client, session.id)
client.beta.sessions.archive(session.id)
client.beta.environments.archive(env.id)
client.beta.agents.archive(agent.id)
```